Channel memory is where Claude Tag, the Anthropic product that adds @Claude to a channel, keeps its instructions for a given channel. Anyone in the channel can read channel memory, and anyone in the channel can correct it. In an IT help channel, it can hold instructions such as who handles a particular kind of request and how duplicate requests should be treated.